To address speed and resource use in a user-management API, one example prompt asks for pooled database connections, efficient and properly indexed queries, handling of request timeouts, and optimized memory usage. Response caching is requested with a condition, "where appropriate". The PostgreSQL tables underneath are to have proper indexing, constraints and relationships, with migration scripts supplied. These database and performance requests appear in the sample Claude Code REST API prompt in Anthropic's guide "Scaling agentic coding across your organization".